Mei reviews models at a boutique research firm. She opens a manufacturer's forecast and finds that the yearly charge for wear on equipment was typed in by hand, with no tie to what the company plans to spend on new plant.

The initiating-coverage skill in the equity-research plugin of Anthropic's financial-services repository avoids this. Step 3 (Model Operating Expenses) of its Task 2 workflow gives Claude three instructions for depreciation and amortization (D&A):

1. Link D&A to the CapEx (capital expenditure) schedule.
2. Apply the depreciation rates from the Assumptions.
3. Calculate annual D&A.

This matches a formula rule of the same workflow: all numbers should flow from assumptions, so that changing an assumption updates the entire model. If Mei alters a depreciation rate or the CapEx schedule in a model built this way, the annual D&A changes with it.